**Adaptive thinking versus extended thinking on Claude Sonnet 5.6**

*I keep seeing "adaptive thinking" and "extended thinking" and assumed they were two names for one feature. Which does Claude Sonnet 5.6 use?*

They are separate modes, and Claude Sonnet 5.6 uses adaptive thinking. In that mode the model itself decides how much to think, and on Sonnet 5.6 it is always on. Your control over depth is the effort parameter, which defaults to `medium` on the Claude API.

Extended thinking is the manual mode found on earlier Claude models, where the developer sets a thinking budget with `budget_tokens`. If a tutorial revolves around choosing a `budget_tokens` value, it describes that earlier mode. With Claude Sonnet 5.6, effort is the setting to adjust.